**Q: What kinds of ordering problems does Claude Security's early reachability audit look for?**

Three shapes. The early reachability audit, stage 2 of the attack-surface-analysis skill in the Claude Security plugin for Claude Code, compares when a program processes each message type against when the protocol permits it, and it checks the gaps for these patterns:

1. **Missing state guard**: a handler runs in states where its message is invalid, and nothing checks.
2. **Parse before state check**: a guard exists, but the message body is handled before the guard runs.
3. **Out-of-order and repeated transitions**: transition messages are accepted in a forbidden order, or accepted again when only one occurrence is permitted.

The audit's final report counts its state-ordering findings by these shapes.